**We've been running agents for a while with one broad API key. What's the preferred way for our backend to authenticate to the Claude API when it drives Managed Agents?**

There are two recommended options for a Claude Managed Agents (beta) deployment, in order of preference. Where you can, authenticate through a Workload Identity Federation rule that is enabled in one workspace only. Where that isn't possible, use an API key scoped to one workspace.

Both options confine your application's credential to a single workspace, so a broader key is worth replacing. If you use Claude Models on Google Cloud (Anthropic managed), learn how access works through Google Cloud IAM before you rely on workspaces to limit access.